**Worked example: web search and a shell command in one Claude response**

A Claude Messages API request defines two tools. `web_search` is a server tool, which the API runs. `run_command` is a client tool, which your code runs. Claude calls both in one group of parallel tool calls, and this response arrives:

```json
{
  "stop_reason": "tool_use",
  "content": [
    {
      "type": "server_tool_use",
      "id": "srvtoolu_01HxbWnMRmbWyMfUtJKC45rA",
      "name": "web_search",
      "input": { "query": "example article" }
    },
    {
      "type": "tool_use",
      "id": "toolu_01PjgRJLbXrXEMZwDNYLnBqk",
      "name": "run_command",
      "input": { "command": "uname -a" }
    }
  ]
}
```

The search has not happened yet. The API holds it back so that the client tool can go first. The only sign is an absence: no `web_search_tool_result` block carries `srvtoolu_01HxbWnMRmbWyMfUtJKC45rA` in its `tool_use_id` field. A waiting `mcp_tool_use` block is recognized the same way.

To proceed, leave the earlier messages in place and append the `content` above, unmodified, as an `assistant` message. Run the command, then append a user message containing nothing but its result:

```json
{
  "role": "user",
  "content": [
    {
      "type": "tool_result",
      "tool_use_id": "toolu_01PjgRJLbXrXEMZwDNYLnBqk",
      "content": "Linux demo-host 6.8.0-52-generic x86_64 GNU/Linux"
    }
  ]
}
```

There is one client `tool_use` block, so there is one `tool_result`. The search call receives none. Send the request with the `tools` array you used before, which keeps `web_search` defined.

The API folds the command output into Claude's unfinished turn, performs the search and carries on. Because Claude called the search directly, the next response's `content` opens with the `web_search_tool_result` block.